Anthropic's triage-nda skill (legal plugin, knowledge-work-plugins repository) assigns YELLOW, meaning counsel review needed, to a non-disclosure agreement that is not fundamentally problematic but shows one or more moderate issues. Examples include a definition of confidential information broader than preferred but not unreasonable, and a term longer than standard yet within market range, such as 5 years for the agreement and 7 years for survival. Others are a single missing standard carveout that could be added without difficulty, and a residuals clause narrowly scoped to unaided memory.